The comps-analysis component of the Market Researcher plugin in the Claude marketplace builds comparable company analyses, which the plugin's listing describes as "institutional-grade". Each analysis includes operating metrics, valuation multiples and statistical benchmarking, and it is delivered in Excel/spreadsheet format. Public company valuation is named in the listing as a use for the component.